Beyond data on individual coins, the CoinGecko connector for Claude offers views of the crypto market as a whole. Its claude.com marketplace listing names three. A global snapshot tracks the overall market. A second view shows which sectors and narratives are leading, with DeFi (decentralized finance) given as the example. The third surfaces today's trending coins together with the top gainers and losers.